**Claude Fable 5.2 thinks by default. I heard thinking blocks `max_tokens: 0` requests, so is prompt cache keep-alive off the table?**

No. The default adaptive thinking on Claude Fable 5.1 and Claude Fable 5.2 is accepted. The setting that gets a `max_tokens: 0` Messages API request rejected is `thinking.type: "enabled"`.

Structured outputs and a forced tool choice trigger rejection too. If your workload uses any of those three, buy the 1-hour cache duration in place of keep-alive requests.

One more rejection case involves the top-level `compaction` parameter. A request from compaction on demand carries it, so never re-send that request as a keep-alive.